"The AI Investment Firm" is a guide from Anthropic about how investment firms use Claude. One of its claims is that two firms can give the same number of people access to Claude and still see different results. The guide attributes the gap to what each firm has built around Claude, and it names three factors: which systems Claude can read and write, how much of the work Claude is trusted to finish, and whether the team's best methods are written down where everyone can run them.